How many test conversations does a ski rental shop's chatbot need? Its developer has written five, all about a customer who reserves skis and leaves happy, and suspects that real visitors will behave differently.

For a chatbot built with Claude, Anthropic's customer support agent guide ties test planning to task breakdown. Splitting the ideal interaction into every task that Claude should perform gives a good sense of the range of interactions that test cases must account for. Some teams find it helpful to visualize this as an interaction flowchart of possible conversation inflection points, meaning the places where the conversation branches depending on what the user requests.

The developer sketches the branches on paper: after the greeting, a visitor may ask about boot sizes, request a group price, or drift off topic. Every branch suggests test cases that the original five never touched.